A regional theater's stage-management agent tidies its working folder after every show, removing old cue sheets. The director wants past productions kept permanently, while new and edited sheets keep saving as usual.

The folder is a memory store in a Claude Managed Agents (beta) self-hosted sandbox, and the relevant `EnvironmentWorker` option is delete propagation. Its default, `memory_sync_deletions="enabled"` in Python, deletes a file from the store once a later sync confirms that the file is still gone locally. Go workers get the same behavior from the zero value, `environments.MemorySyncDeletionsEnabled`. For the theater, `"disabled"` fits, because the worker then never deletes from the store:

```python
worker = EnvironmentWorker(
    client,
    environment_id=environment_id,
    environment_key=environment_key,
    workdir="/workspace",
    memory_sync_deletions="disabled",
)
```

The setting has no effect on uploads or downloads, so changed cue sheets continue to sync in both directions.